**`storage_not_approved` on an EFS request: is my bucket misconfigured?**

*The name made me think Anthropic rejected my Cloud Storage bucket, so I've been staring at its settings. I created the customer's profile about thirty seconds before the call.*

Look at the user profile instead. With Enterprise Frontier Safeguards (EFS, in beta) on Claude Models on Google Cloud (Google managed), `storage_not_approved` tells you to check that the request names an active profile. Verify that the `anthropic-user-profile-id` header holds the end customer's `uprof_` ID and that the profile's `programs.efs.status` is `active`.

Timing may explain your case: a new profile can take a minute or more to reach Google Cloud. The error that sends you to check the region's bucket is a different one, `storage_bucket_required`.